**Reading a response dump: a diagnostic script for PHP**

When a Claude call through the Anthropic PHP SDK behaves unexpectedly, this function shows what came back.

```php
use Anthropic\Messages\ThinkingBlock;

function inspect($message): void {
    foreach ($message->content as $block) {
        if ($block instanceof ThinkingBlock) {
            echo "[thinking] {$block->thinking}\n";
        } elseif ($block->type === 'text') {
            echo "[answer] {$block->text}\n";
        }
    }
    echo "cache created: {$message->usage->cacheCreationInputTokens}\n";
    echo "cache read: {$message->usage->cacheReadInputTokens}\n";
}
```

Lines tagged `[thinking]` print before `[answer]`, because thinking blocks come ahead of the text block. The condition could also be `$block->type === 'thinking'`, although only `instanceof` narrows the type for PHPStan.

**A `[thinking]` tag with nothing after it.** The block exists but its text is empty. On Opus 4.7+, Sonnet 5+, Fable 5/5.1/5.2 and Mythos 5/5.1/5.2, thinking display is omitted by default. Send `thinking: ['type' => 'adaptive', 'display' => 'summarized']` to receive summarized text.

**No `[thinking]` line on Claude Opus 4.7 or 4.8.** See whether the request has a `thinking:` argument. Without one, these two models do not think.

**A `[thinking]` line that nobody requested.** Claude Opus 5 runs adaptive thinking when `thinking:` is absent, and Opus 5.5, Opus 5.6 and Sonnet 5.6 always think. For all four, leaving the argument out equals sending `['type' => 'adaptive']`.

**The last two lines.** If the request set a `cacheControl` marker for prompt caching, `cacheCreationInputTokens` and `cacheReadInputTokens` under `$message->usage` are the fields that verify cache hits.